**`review_options` in the scheduled repository reviewer**

`review_options` is the function in the Claude Cookbook's scheduled repository reviewer, written with the Claude Agent SDK for Python, that builds the `ClaudeAgentOptions` for one review pass. It sets the working directory to the repository under review, supplies the reviewer's system prompt, limits the built-in tools to Read, Glob and Grep, selects `dontAsk` permissions and pins the model. The resulting agent has no write tool and never stops to ask for permission. The excerpt shows these five options only.

```python
READ_ONLY_TOOLS = ["Read", "Glob", "Grep"]
MODEL = "claude-sonnet-5"

options = ClaudeAgentOptions(
    cwd=str(repo),
    system_prompt=REVIEWER_SYSTEM_PROMPT,
    tools=READ_ONLY_TOOLS,
    permission_mode="dontAsk",
    model=MODEL,
)
```